**Q: I heard the ip-legal triage says a US patent attorney has to be registered with the USPTO. Is that so, and where does it send non-lawyers to find counsel?**

That's right. The infringement-triage skill in Anthropic's claude-for-legal repository tells non-lawyers that for US patents the attorney must be registered before the USPTO, and that for other jurisdictions they should use the relevant patent office register. As a starting point it names the professional regulator's referral service: the state bar in the US, the SRA or Bar Standards Board in England and Wales, the Law Society in Scotland, Northern Ireland, Ireland, Canada and Australia, or the local equivalent. For trademarks, it notes that INTA maintains a directory of practitioners worldwide.